**I've just taken over a marketing team and I honestly don't know what a well-run version of it should look like. Does the Kowalah plugin give me something to compare against, or do I start from a blank page?**

You get a starting point. According to its Claude marketplace listing, the Kowalah plugin lets a marketing leader begin from a reference process for their function. That reference process comes with KPIs (key performance indicators) and sourced benchmarks, and the listing gives the purpose as "so you can see what good looks like." The plugin is aimed at marketing team leaders rebuilding how their team works.